**Q: We're building our own proxy for Claude Code and setting `ANTHROPIC_BASE_URL` to point at it. Which API does the proxy actually have to speak?**

It has to speak the Messages API. An LLM gateway that Claude Code reaches through `ANTHROPIC_BASE_URL` uses the Anthropic Messages format, so your proxy must serve `/v1/messages`. The `/v1/messages/count_tokens` endpoint is optional; without it, Claude Code estimates context usage from character counts. Forward the `anthropic-beta` and `anthropic-version` request headers unchanged, and forward `Authorization` too when a claude.ai login authenticates the request to Anthropic. Gateways placed in front of Microsoft Foundry or Claude Platform on AWS also implement the Messages format. One fronting Claude Platform on AWS must additionally forward the `anthropic-workspace-id` header, which that platform requires on every request.